"Model deprecations" is a Claude Platform page, at https://platform.claude.com/docs/en/about-claude/model-deprecations, that gives the lifecycle status and retirement commitments of every Claude model. Claude Sonnet 5 illustrates both kinds of information. Its status is Active (legacy), and its retirement will come not sooner than June 30, 2027. The page's coverage extends across all Claude models and is not limited to the Sonnet line.